**First time doing a Zoom Virtual Agent web integration. A colleague told me to check the us01/eu01 environment before going ahead. Is that a real check, and is there more?**

Your colleague is right, and there are two more items. The web reference map in the virtual-agent skill of the Zoom plugin, a partner-built Claude plugin in Anthropic's knowledge-work-plugins GitHub repository, says to keep three things in your preflight checks, the checks you run beforehand. The first is the script host. The second is the CSP (Content Security Policy). The third is environment alignment, for which the map names `us01` and `eu01`. Checking only the environment would therefore skip two of the three items that the map lists for a Zoom Virtual Agent web integration.